An organization may want all of its people to have the same curated set of Claude Code plugins. The set can be packaged as a bundle, which is a single plugin that declares the others as its dependencies. Rolling that bundle out across the whole organization is an administrator's task, done in managed settings by adding the bundle to `enabledPlugins`.